# Resuming a Subagent in Claude Code

A subagent in Claude Code is a specialized assistant that handles a delegated task in its own context window and returns a summary to the main conversation. Every invocation produces a new instance. Asking for the same subagent a second time does not pick up the earlier run. To carry an existing subagent's work forward, you ask Claude to resume it:

```text
Use the code-reviewer subagent to review the authentication module
[Agent completes]

Resume that subagent and have it analyze the authorization logic
[Claude resumes the subagent with full context from previous conversation]
```

The resumed reviewer still holds its whole conversation history: each tool call it made, the results that came back, and its reasoning. If it launched background subagents of its own, the results they delivered during its run belong to that history as well. Claude Code versions before v2.1.304 had a gap here, because a subagent that Claude messaged or resumed immediately after it finished could forget its latest work.

Resuming depends on having a way to address the agent. Claude is handed an agent ID when a subagent completes, and it resumes the agent by calling the `SendMessage` tool with that ID, or with the agent's name, in the `to` field. Agent teams do not have to be enabled for this. They are required only for structured team-protocol messages such as `shutdown_request` and `plan_approval_response`.

Two built-in agents are an exception. Explore and Plan can finish without giving Claude an ID to resume them with, so work that you expect to continue belongs with `general-purpose` or a custom subagent.